A job seeker usually needs two views of their career at once: a plan for what comes next and a record of what is already done. In the Claude Academy walkthrough on planning a career path, one request to Claude covers both. The future-facing half arrives as a DOCX document called the Career Action Tracker. The evidence of past work, meant as raw material for cover letters and resume lines, arrives as an XLSX spreadsheet called the Skills Portfolio Log.